The setting that lets users access the Office Store, which Microsoft now calls Microsoft Marketplace, is not a prerequisite for deploying Claude for Outlook. Admins can leave it off and still deploy the add-in through the Microsoft 365 Admin Center. Microsoft states that the setting does not apply to Outlook add-ins.